A dropped or cleared thinking block splits the prompt cache of a Claude API conversation at the position of that block. Tools and the system prompt stay cached, while messages miss from the removed block onward. The loss can be larger with interleaved thinking, which puts thinking blocks between tool calls, because a strip or a drop in such a history can invalidate more of the cache.